"Why does scoring a slide deck need a container at all?" asks a designer who codes on the side. She also wants to avoid sitting through a build just when it is time to grade.

In the Eval-Driven Agent Development workshop, part of the GitHub repository anthropics/cwc-workshops, the grader that scores generated decks uses a render image, which is LibreOffice packaged in a container. The image is built from the workshop folder with one command:

```bash
docker build -t cwc-pptx-render .
```

The workshop's CLAUDE.md, which holds its instructions for Claude, covers the timing as part of repository setup. Claude is told to kick off that build as soon as possible in a subagent, a helper agent that takes on the job separately, so that the `cwc-pptx-render` image is pre-built before she needs it.